`scopes` and `appendOfflineAccess` are fields of `inferenceIdpOidc`, the managed Claude Code setting (v2.1.347 or later) for company sign-in to an LLM gateway. `scopes` is a string that lists the scopes to request, separated by spaces. It defaults to `openid profile email offline_access` and is required when `bearerTokenType`, the field that picks the token sent to the gateway, is `"access_token"`. `appendOfflineAccess` is a Boolean, `true` by default, that decides whether `offline_access` is added to `scopes` when `bearerTokenType` is `"access_token"`.